When a status report contains bad news, that news belongs at the top and should not be tucked behind positive items. More generally, whatever matters most should open the update. Failing to do this is called burying the lead, and the stakeholder-update skill in Anthropic's product-management plugin names it as the mistake made most often in updates to stakeholders.